The deal-team-summary skill connects to two other skills inside Anthropic's corporate-legal plugin (repository anthropics/claude-for-legal). Its input comes from diligence-issue-extraction, whose accumulated findings it reads to build a deal team brief. Its onward handoff is to closing-checklist: any "decision needed" items from the brief that resolve into closing conditions are placed on that checklist.